**I keep running split tests on my Brevo emails, and honestly I'm never sure the "winner" really won or just got lucky. Is there anything in the Brevo Skills – Automations.app plugin for that?**

Yes, the skill for this is brevo-ab-testing. According to the Claude marketplace listing for Brevo Skills – Automations.app, it does three things. It designs A/B tests for Brevo email campaigns, meaning comparisons between versions of a campaign. It chooses appropriate measures of success for the test. It also avoids declaring winners from noisy data, which addresses your doubt about whether a result reflects a real difference or chance.